# How to begin a post-quantum cryptography migration, following Anthropic's advice

Michael Moore, Anthropic's Cybersecurity Lead, laid out a starting sequence for a post-quantum cryptography (PQC) migration in the December 18, 2026 article "Seven security projects for defenders to start now." A PQC migration here means moving an organization's systems to NIST's post-quantum standards. His first step is to name an owner and start an inventory that covers both key exchange and signatures.

**1. Pick a reference.** The NSA's guidance is written for National Security Systems. Moore says it is still a good starting point for any security team.

**2. Build the inventory.** Record where the organization uses cryptography in three places: its applications, its infrastructure, and its suppliers.

**3. Let agents do the searching.** According to Moore, AI agents can handle much of this work by scanning code and configurations for cryptographic libraries, algorithms, and certificates. They can also keep the inventory current as systems change.

**4. Ask vendors for their timelines.** Much of an organization's cryptography lives in products that it buys, so Moore advises asking each vendor when it plans to migrate.

**5. Assess, prioritize, change.** With the inventory in hand, assess the risk, set priorities, and then make the changes, in that order.

**6. Read up on crypto agility.** Crypto agility refers to systems that can swap cryptographic algorithms without major rework. NIST has a paper on the subject that covers how to approach a transition to such systems, and Moore calls that a good idea.